A marketing analyst on a Claude Team plan built a plugin for campaign reports and gave a colleague access while they worked on a launch together. That colleague has since moved to another project, and the analyst wants the plugin to stop showing up in their Claude.

The **Share** dialog in claude.ai or the Claude desktop app handles removal as well as adding. The analyst opens the plugin, selects **Share** again, finds the colleague in the list of people with access, and removes them. From then on the plugin stops loading for that person. A shared plugin stays in someone's list only for as long as its creator shares it, so taking the name off that list is the whole job. Sharing with named people works the same way on Enterprise plans.